**`run_in_background` as a tool input of your own**

`run_in_background` is an example name for an input that you can add to a custom tool on the Claude Messages API so that Claude chooses whether a call is async. It is your own input, and your application acts on it by answering with `status: "running"`. Nothing in a tool's definition marks the tool as async, so the decision is made for each call. Two other policies are to answer every call of a slow tool with a running result, or to do so only when the tool hasn't finished after a few seconds.